**What exactly do I send so the Messages API throws away bad thinking blocks on Claude Fable 5.2? I need the parameter and header names.**

Set `thinking.block_binding.prefix_mismatch_behavior` to `"drop_block"` and include the `thinking-binding-controls-2026-08-01` header, because the setting is in beta. A thinking block becomes invalid when the system prompt, the tools, or a message ahead of it changes between requests. Without this setting, the Messages API rejects such a request. With it, the API discards the invalid blocks, which is already the default on the Message Batches API.

There is a cost to check first. Claude Fable 5.2 may redo the thinking that was dropped and spend more output tokens, so measure output tokens on your own tasks before you depend on `"drop_block"`.